An engineer on a travel-booking chatbot builds a dashboard that labels each turn "prompt changed" or "cache expired," and some labels are plainly wrong. The dashboard uses cache diagnostics from Claude's Messages API, which compares a request with a previous one, next to `usage.cache_read_input_tokens`. That combined reading is valid only on turns that sent a real `previous_message_id` and got a finished comparison. A `cache_miss_reason` of `null` means the comparison was still pending, so the next turn should be checked. The types `previous_message_not_found` and `unavailable` mean no comparison was produced. This Python SDK helper filters those turns out:

```python
def can_interpret(prev_id, response):
    if prev_id is None:
        return False
    d = response.diagnostics
    if d is None:
        return True
    if d.cache_miss_reason is None:
        return False
    return d.cache_miss_reason.type not in (
        "previous_message_not_found",
        "unavailable",
    )
```